**`issuer_id` and `issuer_name`**

`issuer_id` and `issuer_name` are the two fields that identify a federation rule's issuer in the `FederationRule` object returned by the Claude API's Update Federation Rule endpoint (`POST /v1/organizations/federation_rules/{federation_rule_id}`). `issuer_id` is immutable, so an update cannot change it, and it is not among the endpoint's body parameters. The example 200 response shows both as strings:

```json
{
  "issuer_id": "issuer_id",
  "issuer_name": "issuer_name"
}
```